Tomás is naming a line of running shoes. He has typed his favorite name into a search box and found no exact match, but he worries about existing brands that sound alike when spoken, look alike in print, or carry the same idea in other words.

Those are kinds of conflict that Haloo Trademark Clearance, available through the Claude marketplace, is described as finding. According to Haloo's listing, the search uses 62 retrieval algorithms that identify identical, phonetic, visual, conceptual, and related conflicts. His three worries line up with the phonetic, visual and conceptual categories. The listing also states the scope: Haloo scans hundreds of millions of records across live global trademark registries. To use it, Tomás adds Haloo Trademark Clearance to Claude and asks Claude to run a clearance search for the shoe name.